# How to Get and Answer a Plan with html-plan

The html-plan community plugin turns a task description into a plan on an HTML page that you answer directly. These steps cover one round, from the request to the reply.

1. **Check the one requirement.** html-plan needs `node`, which it uses to pack the page into a single file. It has no other dependencies.

2. **Run the slash command.** Type `/html-plan` and follow it with a description of the task. The plugin's README gives this example:

   ```
   /html-plan add send later to the composer
   ```

3. **Read the closed tree first.** The plan is laid out as a tree of claims, made of a Title and three levels, and each of them answers a different question. In its closed state the tree works as the summary.

4. **Open it one level at a time.** Each level that you expand takes you further into the detail of the plan.

5. **Give your input on the page.** You can pick among options, edit a schema, and leave a comment on any claim or any line.

6. **Press Respond.** The **Respond** button gives you one answer.

7. **Paste that answer back to Claude.** You carry out this last step yourself, and a single paste of the one answer is what goes back.